# Glossary: terms that decide whether project tags are reachable

These entries cover the Admin API for project tags, through which an organization's own systems label claude.ai projects for cost reporting.

**Archived project.** A project whose tags remain readable and settable through the endpoints. Contrast with *deleted project*.

**Beta header.** The identifier for this beta feature: `ce-project-tags-2026-10-09`.

**Classic project.** A project that bundles chats. Its `claude_proj_` ID isn't the ID in its claude.ai URL. The endpoints support it.

**Deleted project.** A project for which the endpoints return a `404` error. Its tags can no longer be read or changed through them.

**Eligible organization.** A Claude Enterprise organization that qualifies for the beta. It has access without turning anything on. Organizations that aren't eligible have no access.

**Feature-created project.** An informal name for a project that claude.ai creates for a feature of its own. Requests for it return `404` even though it exists in your organization.

**New projects experience.** The kind of project that is one ongoing conversation in which Claude coordinates related work, with an ID that starts with `chan_`. The endpoints support it.

**Project tag.** A tag key (the category, such as `cost_code`) with a value (the code, such as `CC-2075`). A project holds one value for each tag key.

**Trusted devices.** A protection on a project that puts it beyond the endpoints' reach. Along with feature-created projects, it is one of two known explanations when an existing project in your own organization returns `404`.

**`404` error.** The response for excluded projects, which include deleted, protected, feature-created and other organizations' projects. Others can return it too.